**The MCP authorization flow in order**

The MCP authorization flow (Model Context Protocol 2026-07-28, HTTP transports) has these steps:

1. The client's request without a token gets a 401 with `WWW-Authenticate`.
2. The client fetches Protected Resource Metadata, which lists trusted authorization servers.
3. It fetches authorization server metadata.
4. It identifies itself with a pre-registered ID or a metadata document.
5. It records the issuer and opens the authorization URL in a browser.
6. The user logs in and consents.
7. The client validates `iss`, the returned issuer value, and exchanges the code for an access token.
8. It repeats the MCP request with the token.